Paying $45 gets a Claude subscriber $50 of usage credits, paying $200 gets $250, and paying $700 gets $1000. Those prices reflect discounts of 10%, 20%, and 30%, with the full 30% reserved for the largest option. These three amounts are the available sizes of usage bundles, the prepaid credits offered on Pro, Max, Ultra, and Team plans. Anthropic may change the prices and plans at its discretion.